A link-checking script reports Nebraska's Medicaid rule files as broken, yet the data engineer who wrote it can download them without trouble. Her script sends HEAD requests, which ask only for headers. The `STATES.md` scrape checklist in the fraud-detection skill of Anthropic's anthropics/healthcare repository records the mismatch: on the Nebraska Secretary of State's React rules portal, curl returns 200 but HEAD returns 405. Nebraska's policy is Title 471 NAC, about 43 per-chapter PDFs served through this path:

```
/api/fileStorage/GetAsByteArray/chapter-pdfs/<blob>
```

Two other states in the checklist also publish rule-based Medicaid policy as PDFs. Mississippi's Administrative Code Title 23 has 39 per-Part PDFs on one flat index, with an entire-code PDF linked as well. New Mexico's Program Rules are the NMAC 8.3xx per-part PDFs, about 75 in total. All three rows note curl 200 and no login.